A college student on Claude's Free plan hears a roommate describe a throwaway conversation that never appeared among his past chats. The roommate pays for Max, so the student assumes that she would need to upgrade to get the same thing.

No upgrade is needed. The roommate was using an incognito chat, a temporary conversation that isn't saved to chat history or to Claude's memory. Incognito chats are available to all Claude users, across the Free, Pro, Max, Ultra, Team, and Enterprise plans.

To try one on her Free account, the student starts a new chat outside of a project and clicks the ghost icon in the upper right corner of the screen. A black border and an "Incognito chat" label confirm that the mode is on.